The contractor who built a wedding-cake costing tool on Claude Sonnet 4.6 left behind a hard-coded cap on how much the model may deliberate. The new maintainer wants to retire the number cleanly.

The cap is `budget_tokens` from extended thinking, which is deprecated on the Claude 4.6 models. Its replacement is adaptive thinking, where Claude decides how much reasoning a request needs. Moving a Claude API request takes three steps:

1. Set `thinking` to `{type: "adaptive"}` and remove `budget_tokens`. Omitting `thinking` works only on models where thinking is always on or on by default; on Claude Sonnet 4.6, omitting it turns thinking off.
2. Set `output_config.effort` to control depth. Begin with Anthropic's recommended levels and compare them on the tool's own evaluations, without converting the old budget.
3. Size `max_tokens` for thinking plus response text. On `stop_reason: "max_tokens"`, raise the limit or lower effort.